Checkboxes in a surveying firm's map software are minute, and the agent that toggles map layers lands a hair away from them. The developer captures a 4K monitor, then squeezes the image into a fixed square before handing it to Claude's computer use tool.

A click that reaches the right area but misses the target usually has one of three causes: the target is very small, downscaling a 4K or larger source discarded detail, or the aspect ratio was distorted. This setup has all three. The remedies match them. Keep the `zoom` member enabled and implement it, so Claude can examine a region at full resolution; on `computer_toolset_20260801` it is on by default. Capture at a lower DPI, or crop to the part of the screen that matters, such as the layer panel. When resizing, preserve the aspect ratio instead of forcing a square.